Claude Desktop on 3P (Claude Desktop on a third-party provider) keeps its application data in a separate directory. Because of that, it can coexist with Claude Enterprise on one computer, and an organization can run both side by side while it migrates. The separation isn't total: the two share a few folders, such as `~/Claude/` and `~/.claude/`.